**Q: I'm new to bank templates. Mine has yellow boxes with white instruction text, and I figured the finished slide should keep those colors since the template came that way. Is that wrong?**

Yes, going by the pitch-deck skill in Anthropic's financial-services repository, which Claude follows when populating pitch deck templates. It calls this mistake inheriting placeholder contrast: the data gets filled in, but the placeholder's light text on a colored background, such as white on yellow, stays, and the slide is hard to read. The skill explains that placeholder colors are deliberately distinct to signal "replace me." Production slides, meaning the finished output, typically use dark text on light backgrounds for body content.